**Questions and Answers: Team Links for Claude Code Sessions on Enterprise and Team Plans**

*What can I share with a link?*
A Claude Code cloud session or a Remote Control session, so that other people can read the conversation. Chats on claude.ai are shared and unshared through a separate feature.

*Which visibility settings will I see?*
On Enterprise and Team plans there are two: **Private** and **Team**. With **Team**, other members of your claude.ai organization may be able to open the session.

*Does a colleague need access to the code?*
For a cloud session, yes. The colleague needs access to each of the session's private repositories through their connected GitHub account. Remote Control sessions differ: members who lack repository access may be able to open the link.

*I archived the session. Is the link dead?*
No. Archiving leaves the link working. For a Remote Control session, the same holds after you close your terminal or switch Remote Control off.

*I'm leaving the organization next week. Will my Team links end when I go?*
Your departure does not end them. A link shared as **Team** keeps working after you leave the organization or are removed from it.

*So how do I end a share?*
Set the session's visibility to **Private** again. Do it before you finish with the session or exit the organization. Someone with three **Team** links who is about to change organizations should set each of the three sessions to **Private** before leaving.